**The `effort` key inside `output_config`**

Within a Claude Messages API request, `output_config.effort` holds the effort level, which determines how many tokens Claude spends responding. One value governs the entire request. Effort is always on, so omitting the field simply leaves the model's own default level in force. This Python SDK call asks Claude Opus 5.6 for `low` effort:

```python
client = anthropic.Anthropic()

response = client.messages.create(
    model="claude-opus-5-6",
    max_tokens=4096,
    messages=[{"role": "user", "content": "Suggest a title for my meeting notes"}],
    output_config={"effort": "low"},
)
```